**Can I hardcode the one key that signs our Claude Code session tokens? Simpler than dealing with a key set.**

Don't pin a single key. Anthropic periodically rotates the keys that sign session tokens for Claude Code self-hosted environments (public beta on Team and Enterprise plans). Keys from before a rotation stay in the published JSON Web Key Set (JWKS) long enough for the tokens they signed to keep verifying, so work from the whole set.

Each token's header has a `kid` field naming the key that signed it. When a token shows a `kid` missing from your cached set, refetch the JWKS once before rejecting the token. Right after a rotation, new tokens are signed with a key that your cache doesn't hold yet.